**Session still `running` after `session.error`. Is it stuck?**

*I always took a `session.error` event to mean everything had halted. My Claude Managed Agents session with async tools (beta) emitted one on its stream, and the status still reads `running`. Bug?*

No, this is expected behavior. With async tools, many errors stop the agent without ending its scripts, and the session can stay `running` while scripts are open. A `session.error` event therefore doesn't guarantee that the status changes.

If you want those open scripts to end, interrupt the agent. Code that waits for the status to leave `running` after an error should account for this case.